**Telling a tool request from a finished answer**

An application running Claude's text editor tool (`str_replace_based_edit_tool`) must distinguish a response that asks for a file operation from the closing one. In a syntax-error fix with `claude-opus-5-6`, the model first requests a file read (`view`), next a text replacement (`str_replace`), and finally explains in text what it changed. The two requests are marked `"tool_use"`, while the explanation is marked `"end_turn"`. Both values appear in the Messages API response field `stop_reason`.